After months of additions, Hana's instruction file for her support team's reply style had grown to 800 lines, most of it product background. The file is the `SKILL.md` of a custom skill, the folder of instructions that Claude loads when a request matches the skill's description.

A skill's main `SKILL.md` should stay under 500 lines, with detailed reference material moved into separate files. The reason is that Claude reads all of `SKILL.md` each time the skill loads, while it opens a separate file only when a step calls for it.

Hana keeps the reply procedure in `SKILL.md` and moves the product background into a file in a `references/` folder next to it. She then names that file at the step that needs it:

```markdown
3. For questions about a product's features, read `references/product-background.md`.
```